To let customers book online, a site owner can ask Claude for a booking section listing the business's services and opening hours. Visitors who book receive both a confirmation and a reminder, and an email about every booking goes to the owner. No payment is taken as part of booking. This feature belongs to WeInc, a connector in the Claude marketplace that makes and publishes websites from a chat.